**Decision Guide: Choosing a Training Format for Claude Cowork**

Users who receive no enablement may treat Claude Cowork, Anthropic's product for delegating multi-step knowledge work, as indistinguishable from Chat. A training program exists to build the habit of delegation: describing a task, providing context and tools, and coming back to finished work. Four structured formats serve different needs within one program.

| Need | Format |
|---|---|
| Give every employee a first experience of delegating | All-Staff 101 session |
| Fit Cowork to one team's workflows | Department-level enablement |
| Offer hands-on help with work in progress | Office hours |
| See which departments have completed training | LMS integration |

**Choose an All-Staff 101 session** to reach everyone. It is a 30–60 minute workshop, and each attendee finishes a real delegation-style task before it ends. That task must yield a deliverable, not just a chat response. The interface and file access are taught while the task is being done, not as standalone steps.

**Choose department-level enablement** when a team needs to see Cowork applied to its own function. These sessions are customized, have executive sponsors, and center on a real task from the team's actual work instead of a demo walkthrough. Teams leave with ready-to-customize workflow templates and the skills and plugins relevant to them.

**Choose office hours** for continuing support. They are weekly or biweekly drop-in sessions where users bring real work and get hands-on help from champions, the enthusiastic adopters who drive peer adoption.

**Choose LMS integration** for tracking. Packaging training as courses in a learning management system lets you monitor completion rates across departments and identify teams that need additional support.